**Q: Our old Claude Desktop managed configuration still says `isDxtEnabled`. Is that name fine to keep?**

No. Claude Desktop v1.40609.0 (2026-08-27) deprecated it along with four other key names, each accepted only until October 7, 2026, 12:00 PM Pacific Time, with an in-app warning from September 10, 2026. Rename them as follows:

- `inferenceGatewayHeaders` becomes `inferenceCustomHeaders`.
- `trustBootstrapLocalExec` becomes `trustBootstrapDelivery`.
- `enduserAttribution` becomes `endUserAttribution`.
- `isDxtEnabled` becomes `isDesktopExtensionEnabled`.
- `isDxtSignatureRequired` becomes `isDesktopExtensionSignatureRequired`.

The change was marked breaking and listed for third-party (3P) deployments. After the cut-off, a renamed key's old name falls back to its fail-closed value or its default, so the value you wrote under the old name no longer takes effect.